**When to use Thinking and when to use Verbose**

**Thinking** and **Verbose** are view modes, settings for how much detail the chat transcript shows in Claude Desktop's Code tab. Use **Thinking** to follow Claude's reasoning while tool calls stay collapsed into summaries; it is listed only after Claude has produced thinking in that session. Use **Verbose** when you are debugging why Claude took a particular action, since it displays every tool call, file read, and intermediate step.